**Explaining Claude's PDF handling to my team in one slide. What are the stages?**

*Short version, please.*

PDF support on the Claude API, available on all active models, works in three steps:

1. **Extraction.** The system turns each page into an image and extracts that page's text, supplying the text alongside the image.
2. **Analysis.** Claude receives the document as this combination of text and images and analyzes both.
3. **Response.** Claude uses the PDF's contents in its answer if they are relevant, drawing on textual and visual content alike.

Your slide should note that PDF support relies on Claude's vision capabilities, so the limitations and considerations that apply to other vision tasks apply to PDFs too.